Overnight, an accessibility-audit agent crawls a client's website, hands page groups to subagents and calls a browser tool repeatedly. The developer has been guessing at the output limit: 2,000 tokens, then 8,000, then 12,000, with runs still stopping short.

The agent uses Claude Opus 5 at `xhigh` effort, the second-highest level of the parameter that governs token spending. For Claude Opus 5 and Claude Opus 4.8 running at `xhigh` or `max`, a reasonable starting `max_tokens` is 64k tokens. A large value matters because the model needs room to think and act across its tool calls and subagents. The relevant Messages API fields look like this:

```json
{
  "model": "claude-opus-5",
  "max_tokens": 64000,
  "output_config": {"effort": "xhigh"}
}
```

The 64k figure is a first setting, and the developer tunes it from there.